**I'm scripting plugin installs with `claude plugin install`. Will it stop and ask for the plugin's settings?**

No. Run from your shell, Claude Code's `claude plugin install` doesn't prompt for `userConfig` values, the options a plugin declares for its users to fill in. It does save whatever you supply as `--config KEY=VALUE`, using one flag per option:

```shell
claude plugin install my-plugin@my-marketplace --config api_url=https://example.com
```

When options are left unset, the command can print a line saying how many are `not yet set`. You can fill those in later with `/plugin configure <plugin>@<marketplace>` in a Claude Code session.